The Okafors keep their money at more than one institution, and some accounts sit outside what their wealth manager's main custodian holds. He wants one view of how everything is registered before discussing their estate plan. A single custodian can't give him that. In the estate-and-tax-brief skill of Anthropic's Claude for Financial Advisors plugin, Step 4 also reads from the portfolio platform, for example Orion Connect or Addepar. That platform provides consolidated titling across held-away and multi-custodian accounts, beyond what any one custodian shows. Titling here means how an account is registered, such as individual, joint, IRA/Roth or trust. The skill pulls the portfolio platform's data alongside the custodian's and the alts platform's, and that output becomes the actual side of the comparison against the estate plan.